**Is the harness-integrity gate a sandbox for the hill-climbing agent?**

*Experienced with CI, new to `/claude-api hillclimb`. I'm counting the gate and the allowlist as two layers of defence.*

Count one boundary plus a change detector. The eval scaffold's gate hashes the runner, lockfiles beside it or in its working directory, and the files in `_state.json.harness_paths`, then halts the next run on a mismatch. That reveals edits to those files and nothing more.

Its blind spots are `node_modules/`, interpreter versions, SDK versions and every file that `harness_paths` doesn't list. It also cannot stop an agent that is already able to write anywhere you can. Containment comes from the scope of the allowlist entry for the runner command, so keep that entry to the single command and pin dependencies with a lockfile and `npm ci`.